An open-source maintainer clones a stranger's fork to review a contribution. Before letting Claude Code work in that directory, she wants to know which of the project's configuration files it would pick up, and whether any of them execute something.

The folder trust prompt gives her that information as of Claude Code 2.1.326. It now names the project settings files Claude Code will load. This holds in both places the prompt appears: at launch and in `/cd`.

The two places differ in one respect. At launch, the prompt also marks the files that run commands; that marking is stated only for launch. To see it, the maintainer navigates to the fork's directory and starts Claude Code there:

```bash
claude
```

The release also improved the folder trust prompt to say why Claude Code exited.